Tool Safety is a key security principle of the Model Context Protocol (MCP). Tools, the functions that servers offer for an AI model to execute, represent arbitrary code execution and must be treated with appropriate caution. Hosts, the LLM applications that initiate connections, must obtain explicit user consent before invoking any tool. Users should understand what each tool does before they authorize its use.